`1/sqrt(n·R)` gives a quick estimate of the noise floor, meaning the half-width of the paired-difference 95% confidence interval, for an eval whose metric is a pass rate. Here n is the number of cases and R is the number of reps (repeat runs per case). With 25 cases × 2 reps it comes to about ±14 points, and with 100 × 2 about ±7. The figure is rough and is meant for pass rates, for example when sizing an eval of a Claude API prompt.